The technical lead of a tide-forecast app for surfers wants Claude API calls restricted to her company's networks. Her co-founder asks two things before approving: is this a finished feature, and which agreement does it fall under?

The feature is IP allowlisting, which compares the public IP address of each covered request with a list of ranges and denies the request if the address isn't allowed. Its status is beta, and its settings and behavior can change during the beta. Any monitoring or automation that she builds around today's behavior may therefore need revisiting.

On the second question, IP allowlisting is available under the organization's agreement with Anthropic, such as the Commercial Terms of Service (https://www.anthropic.com/legal/commercial-terms) and the Service Specific Terms (https://www.anthropic.com/legal/service-specific-terms).